**When a Claude Tag entry doesn't follow the usual order**

In an environment that Anthropic hosts, Agent Proxy normally checks Claude Tag Bundles by level: channel, workspace, Slack defaults, then wider attachments. One exception is a domain entry whose place in that order has been changed by a setting of its own. The Claude Tag API (beta, available only to Claude Enterprise organizations) can read such an entry but not update or delete it, and marks it `read_only: true`. The setting responsible is the entry's own priority.